The Usage and Cost Analytics API, Anthropic's beta API for token usage and cost, can filter and group its results along four dimensions. These are the model, the workspace, the API key, and the user or service account behind each request. One of the four is restricted: filtering and grouping by API key works for Claude Console only.